**Smallest extraction call in Python?**

*Anthropic Python SDK. Invoice text in, typed fields out. Show me the call.*

Call `client.messages.parse()` and pass a Pydantic model class as `output_format`. This uses structured outputs, the Claude API feature that makes Claude's response follow a schema sent with the request. The Pydantic class defines that schema.

```python
import anthropic
from pydantic import BaseModel


class Invoice(BaseModel):
    invoice_number: str
    total_amount: float


client = anthropic.Anthropic()
invoice_text = "Invoice #12345\nTotal: $500.00"

response = client.messages.parse(
    model="claude-opus-5-6",
    max_tokens=4096,
    output_format=Invoice,
    messages=[
        {"role": "user", "content": f"Extract invoice data from: {invoice_text}"}
    ],
)
```

Note that `output_format` receives the class `Invoice` itself. The text to extract from goes in the user message, and `model` must be one that supports structured outputs, as `claude-opus-5-6` does.